**Starting fresh in Claude Code and getting the old conversation back**

To begin again with nothing in context, a Claude Code user runs `/clear`, or either of its aliases, `/new` and `/reset`. The old conversation remains recoverable in two ways. `/resume` brings it back, and the rewind menu has a previous-session entry that restores it, though only in the same Claude Code process. To make it easy to spot in the `/resume` picker, pass a name to `/clear`, which becomes the previous conversation's label.